# What the ledger holds in the openshell-policy quickstart, and what it lacks

Anthropic's openshell-policy quickstart, part of the claude-quickstarts repository, confines Claude Managed Agents sandboxes on NVIDIA OpenShell to a ceiling: a signed file giving the most network access a kind of agent may ever have. Its tooling, agentpolicy, keeps an audit log called the ledger. Several open points in the quickstart's ARCHITECTURE.md concern that log.

The ledger does a second job as the home of control state. Stops, breaker counts and the record of which sandboxes agentpolicy made are all read from it, so losing part of it lifts stops and replaces sandboxes. The document says this state belongs in a small store of its own that refuses when it goes missing. Separating the two would also allow the ledger to be rotated.

One kind of entry is written early. A dispatch is recorded before the sandbox exists. When `sandbox create` then fails, the session has left no records, and `shrink`, one of the commands that turn observed use into a policy diff, refuses for the whole window. The document names the `reverify` entry, written after a create, as the better sign that a session really started.

Other events are absent: refusals other than a stop never reach the ledger.

The ledger could also help with ceiling rollback. A signature has neither serial nor date, so an older signed ceiling restored together with its signature still verifies. The document offers two remedies: keep `policy/` where the agentpolicy account cannot write ceilings, or add a serial that verifiers compare with the ledger.